Access Transparency lets Claude customers who have it verify Anthropic's human review of their retained data. Anthropic logs every human read to a tamper-proof entry, and customers with Access Transparency can retrieve those entries. Human reads are limited to begin with, because reviewers can reach only content that Anthropic's automated safety system has flagged.